Someone with an Anthropic Console account, or with access through a third-party provider, can choose among three ways to use Claude Code: the Terminal CLI, the VS Code extension, and the JetBrains plugin. A person with a Claude subscription has the full set, which adds the desktop app and the web version to those three. These options, covering terminal, IDE, desktop, and browser, are the surfaces on which Claude Code runs.